**Q: I'd rather not add another tool. Could I sync each MCP server's skills into a folder and let the model use its regular file reader?**

A virtual mount is allowed, but syncing in advance is not. The host guidelines of SEP-2640 (MCP Skills Extension, created 2026-04-23) let a host mount each server's `skill://` namespace into a virtual path instead of offering a separate `read_resource` tool. Use one mount root per server so that the path encodes the server's identity, and translate file reads under that path into `resources/read` calls. The model then treats every supporting file as a local path. The mount has to resolve reads on access: it MUST NOT be populated by fetching the skill's files ahead of time. Relative references still resolve against the skill's root directory.